An endpoint engineer at a university press pictures launch morning: the announcement goes out, staff try to have Claude organize files on their laptops, and half of them discover they lack the software.

The software is the Claude Desktop app, which Claude Cowork requires for work on local files, desktop applications, or the browser. Cowork is Claude's product for delegated, multi-step knowledge work, and planning its enterprise rollout includes two installation items. First, decide how the app reaches machines: push it through mobile device management (MDM) or have users install it themselves. Central deployment means adding an MDM admin to the rollout team. Second, plan communications so that users know to install the app before launch day. The app is available for macOS, Windows, and Linux (Debian and Ubuntu, in beta).